An explicit cache breakpoint is a `cache_control` field set directly on one content block of a Claude Messages API request. Its correct position is the last block whose prefix, meaning that block plus everything before it, is identical in all the requests meant to share a cache. Below, the fixed instructions carry the marker and the incoming message, which varies, has none. The placeholder stands for text of at least 512 tokens, the caching minimum for Claude Opus 5.6.

```json
{
  "model": "claude-opus-5-6",
  "max_tokens": 1024,
  "system": [
    {
      "type": "text",
      "text": "<long, fixed grading rubric>",
      "cache_control": { "type": "ephemeral" }
    }
  ],
  "messages": [{ "role": "user", "content": "Grade this essay: <essay text>" }]
}
```